**`McpSSEServerConfig` and `McpHttpServerConfig` (TypeScript Agent SDK)**

`McpSSEServerConfig` and `McpHttpServerConfig` are the two URL-based MCP server configs in the TypeScript Agent SDK. Each requires `type` and `url`, with `type` set to `"sse"` for the first and `"http"` for the second. Their optional fields are identical: `headers`, `timeout` and `alwaysLoad`.

```typescript
type McpSSEServerConfig = {
  type: "sse";
  url: string;
  headers?: Record<string, string>;
  timeout?: number;
  alwaysLoad?: boolean;
};

type McpHttpServerConfig = {
  type: "http";
  url: string;
  headers?: Record<string, string>;
  timeout?: number;
  alwaysLoad?: boolean;
};
```